**Q: How do I tell which workspace an Anthropic API key is tied to?**

Look the key up with the Admin API's Retrieve API Key endpoint, `GET /v1/organizations/api_keys/{api_key_id}`, using an Admin API key, and read the `scope` field. In Anthropic's example response, `scope` is an object that ties the key to a workspace:

```json
"scope": {
  "type": "workspace",
  "workspace_id": "wrkspc_01AbCdEfGhJkLmNpQrStUvWx"
}
```

Its `type` is `"workspace"`, and its `workspace_id` holds the workspace's ID, which in the example starts with the prefix `wrkspc_`. The workspace ID sits inside `scope` rather than at the top level of the example response, so the path to read is `scope.workspace_id`.